An IT administrator at a mid-sized logistics company gets a question from her manager: how much did each of the organization's connectors get used on a particular day? She wants to pull the numbers with a script instead of asking around.

The Claude API has a beta endpoint for this, Get Connector Usage, which belongs to the organization analytics group. It reports usage broken down per connector for one given day:

```
GET /v1/organizations/analytics/connectors
```

Since each result covers a single day, her script asks about the day her manager named. The endpoint uses cursor-based pagination, meaning the results come back in pages and a cursor marks where the next page begins. Her script therefore has to follow the cursor through every page to collect the full per-connector picture for that day.